**Q: Why is `content` sometimes undefined when I log Grep results from the TypeScript Agent SDK? I assumed every search returned the matching text.**

The shape of the `Grep` tool's result, `GrepOutput`, varies by `mode`. With `"files_with_matches"` you get a file list, with `"content"` you get content with matches, and with `"count"` you get the number of matching lines per file. Only `numFiles` and `filenames` are always present. Every other field is optional, including `content` and `mode` itself, so guard those reads.

```typescript
type GrepOutput = {
  mode?: "content" | "files_with_matches" | "count";
  numFiles: number;
  filenames: string[];
  content?: string;
  numLines?: number;
  numMatches?: number;
  totalFiles?: number;
  totalLines?: number;
  appliedLimit?: number;
  appliedOffset?: number;
  timedOut?: boolean;
  stoppedByMessage?: boolean;
};
```